`max_tokens`, the cap on a Messages API response's output, deserves a generous value once Claude Opus 5 or Claude Opus 4.8 is set to `xhigh` or `max` effort (effort being the setting for how many tokens Claude spends). At those two levels the model needs room to think and to act across subagents and tool calls. Begin at 64k tokens, a reasonable default, and tune it for your workload.